How far can a cheap setting recover after a prompt rewrite? A developer moving a museum audio-guide script generator to a current Claude model asks this before paying for another eval run.

One measured migration gives a sense of scale. The mid-tier model at low effort scored 0.64 under the dated prompt and 0.98 after cleanup on the frozen model. That is the case for re-testing one cheaper model-and-effort pairing once prompt tuning ends.

The rescue has a condition. It came from round-3 cleanup driven by reading transcripts. Whether the lighter mechanical prompt audit, done before comparing models, recovers such pairings alone is untested. An earlier program suggests it recovers much of the gap, since audited cells scored far above swap-only cells on the same eval, but that evidence is suggestive. He should re-measure on his own eval.